A freelance translator notices that her weekend chats with Claude are looser than her weekday work sessions and wonders whether other people show the same shift. Anthropic's AI Fluency Index, which sampled Claude.ai conversations from January 20–26, 2026, found a small version of it. Saturday rates were slightly lower for some fluency behaviors. Iteration and refinement, such as following up on a first response and sharpening the request, appeared at 81.4% on Saturday compared with a weekday peak of 87.9%. Anthropic read this as suggesting modest differences between casual and purposeful use. The gap should not be overstated: no day in the sample showed meaningful structural deviation, and most behaviors moved by only 1–5 percentage points across the week.